The error result for a subagent's call that waits on you is copied to the primary thread's stream in Claude Managed Agents (beta) sessions with async tools. The copy is made in two cases: the server closes the call, or you deny it. It can come before the call's own event, so a client shouldn't start a call that already has a result. When the subagent's thread is archived, the call might get no copy.